claude.ai accepts images uploaded like files or dragged into the chat window, subject to two limits. A single message holds no more than 20 images, and no individual image may be larger than 10 MB. The count is specific to the chat product. The Claude API allows more per request: 100 images on models with a 200k-token context window and 600 on all other models.